`Tool`, together with `Tool.InputSchema`, is what the Anthropic Java SDK uses for strict tool use on the Claude API. Because strict tool use is non-beta, the request is sent through `client.messages()`, and that path takes its types from `com.anthropic.models.messages`. The `BetaTool*` types in `com.anthropic.models.beta.messages` belong to the other path, `client.beta().messages()`.